**Q: Are there setups where sticky routing never happens at all?**

Yes. Sticky routing, which sends a conversation's later requests straight to the fallback model that answered it, depends on a small stored record. In the Claude API's server-side fallback beta, nothing is recorded under zero data retention (ZDR) or with customer-managed encryption keys, so requests in either setup get no sticky routing.

For other requests, the record consists of a hash of the conversation's start and the model's ID. The conversation's content is not stored.

One more case has no sticky routing for a separate reason: a request that continues a message thread never starts it and never uses it.